An attack on one session is confined to that session, but poisoned memory carries forward and shapes an AI agent's behavior in later interactions, long after the attacker first got in. Countering this calls for keeping users and sessions isolated from one another, verifying the integrity of what has been stored, and setting policies for how long sensitive context is kept. Anthropic's "Zero Trust for AI Agents" guide groups these three requirements under Phase 7 of its agent implementation workflow, "Safeguard agent memory."